**Writing prompts isn't my strength. Can Claude draft the ticket classification prompt for me?**

It can. The Claude Cookbook includes a metaprompt recipe that has Claude write a first draft of a prompt for you. It is the notebook `misc/metaprompt.ipynb` in the `anthropics/claude-cookbooks` repository, available in Google Colab at https://colab.research.google.com/github/anthropics/claude-cookbooks/blob/main/misc/metaprompt.ipynb.

For ticket routing on the Claude API, compare the draft with the key components of a strong classification prompt: the ticket text in `<request>` tags, a clearly defined role, output instructions asking for `<summary>` followed by `<intent>`, the list of valid intent categories, and a few examples showing the format.